Claude Models on Google Cloud (Anthropic managed), the Anthropic-operated Claude API accessed through a Google Cloud project, keeps the Claude API's formats. Its request bodies, its streaming and its responses are those of the Claude API, and so are the `anthropic-version` and `anthropic-beta` headers. The URL is the exception: requests go to a different address than they do on the Claude API.